Ground-truth provenance is the record of where an eval's expected answers came from. Ask about it and store the answer as a tag with one of three values: human-written, human-verified, or a model's outputs, naming which model. The third value matters for scoring. If the expected outputs were produced by a model, reference-match scoring rewards imitating that model and not being right.